A paralegal at a small employment firm asks for tool recommendations and is curious how Claude would know what kind of law the firm practices or which add-ons it already has.

The answer lies in what the related-skills-surfacer skill loads first. This skill, in the legal-builder-hub plugin of Anthropic's claude-for-legal repository, suggests community legal skills related to recent work. Before matching recent tasks against the registry, it tells Claude to read the hub's configuration file:

```
~/.claude/plugins/config/claude-for-legal/legal-builder-hub/CLAUDE.md
```

From that file Claude takes the practice profile and the list of installed skills, the latter so that it doesn't suggest something already installed. It also loads the registry cache from the registry-browser skill. With the profile, the installed list and the cache in hand, Claude checks what the other plugins have been doing and compares that with the registry.